Leila, a staff engineer at a travel company, knows her team's architecture history lives in Confluence. She wants Claude to read it before drafting a proposal, and she is tired of pasting finished drafts back into the wiki. She isn't sure what to connect.

The one to add is the Atlassian Rovo connector. Claude's Confluence access comes through it, and it covers both Jira and Confluence. Once it is connected, Claude can look up prior RFCs (requests for comments, the team's written proposals) and architecture pages while writing a design doc in Claude Cowork. It can also write the new doc straight into her engineering space, which removes the copy-and-paste step. Leila stays in control of the permissions and access.